# Glossary for correcting a Claude Enterprise MCP tunnel's domain or ID

These terms come up when an MCP tunnel install carries the wrong tunnel domain or ID. For a research preview tunnel in claude.ai, the correction procedure applies only on release 3.0.0 or later.

**Stored domain.** The setup component saves the tunnel domain and ID at its first run. When setup issues the install's server certificate, you must remove the stored domain and run setup again, and that holds even if the ID is the only wrong value.

**Setup token.** An Owner (Owner or Primary Owner) provides this credential on the tunnel's page. The rerun of setup works without a valid setup token, except when you obtained one for the correct tunnel.

**`data/`.** On Docker Compose, setup writes its certificate authority (CA) and the proxy's server certificate to this directory. A CA that is already in `data/` is kept when setup runs again.

**CA fingerprint.** This value identifies the install's CA under **Certificates** on a tunnel's page. With a setup-issued server certificate, an Owner may find the fingerprint revoked on the correct tunnel. In that case, replace the CA that setup created right away, and record the old fingerprint. You need it for two later cleanup steps: comparing CA fingerprints and revoking credentials on the wrong tunnel.

**Added host.** This is a Docker Compose host that you added from the first host. One with a wrong value in `.env` still takes calls, and it fails them. If you supply your own server certificate, correct `.env` on every such host, store a connect token there when the ID is new, and apply the change on each host whose `.env` or token changed, one at a time.